A corporate development manager is sizing up a possible acquisition target. She needs its deal history, backers, financials, team, headcount and comparable businesses, and she would like to gather them in Claude. If her company is a PitchBook client, PitchBook Premium in the Claude marketplace is the listing to check, since its company-related tools include these seven:

```
pitchbook_get_company_deals
pitchbook_get_company_investors
pitchbook_get_company_financials
pitchbook_get_team_members
pitchbook_get_employee_counts
pitchbook_get_similar_companies
pitchbook_get_public_equity_data
```

Six of the names match items on her list, and the seventh is named for public equity data. All seven are among the 23 tools that PitchBook Premium lists. She can add it from claude.com/marketplace/plugins/pitchbook with the "Add to Claude" button.